**Someone pastes a whole log file**

A bug-report helper lets users paste anything into a text box and forwards it to the Claude API. Most submissions are a few lines, but occasionally someone drops in an enormous server log. The developer's workaround is a character cutoff chosen by guesswork.

The token-counting endpoint can serve as an ingestion gate for unbounded user-supplied input. The application counts tokens first, before the model call, and compares the result with a threshold of its own choosing. An oversize payload then takes one of three routes:

- Truncate it.
- Summarize it.
- Route it to the Files API instead of inlining it in the prompt.

Input under the threshold passes through unchanged. One limit shapes the counting request: the endpoint rejects server tools, so the developer should leave them out of the request being counted.